The Zoom REST API can be used from an app's backend to create and manage breakout rooms, according to the Zoom plugin's breakout room guide, which notes that creating them requires the `meeting:write` scope. The guide's example POSTs a `rooms` array, each entry having a `name` and `participants` given as email addresses, with a bearer access token in the `Authorization` header.

```javascript
const response = await axios.post(
  `https://api.zoom.us/v2/meetings/${meetingId}/batch_registrants`,
  {
    rooms: [
      { name: 'Room 1', participants: ['user1@example.com'] },
      { name: 'Room 2', participants: ['user2@example.com'] }
    ]
  },
  { headers: { 'Authorization': `Bearer ${accessToken}` } }
);
```